**Upgraded `Anthropic` from 3.x to 10.x on NuGet. Is this even the same library?**

*I inherited a C# service that referenced `Anthropic` 3.x. I bumped it to a 10.x release and it looks like a different SDK.*

It is a different SDK. The package name changed hands: versions 3.X and below of `Anthropic` were the community-built tryAGI SDK, and from version 10 onward `Anthropic` is the official Anthropic SDK for C#.

You have two routes. Staying on `Anthropic` 10+ means that you are working with Anthropic's official client for the Claude API. If the service has to continue with the former community client, change its package reference to `tryAGI.Anthropic`, which is where the tryAGI SDK has moved.